A pub-quiz generator on the Claude API has a main agent that assembles the evening's rounds and subagents, separate concurrent requests with their own contexts, that each draft one round. The owner has capped what a quiz may cost. The developer copied the main agent's model and effort setting to the subagents, then considered a change because one round came back faster in isolation.

The subagents' model and effort are a separate choice from the main agent's, and should match the subtask of drafting a round. The verdict comes from the whole task, though: the seconds, quality and cost of a finished quiz, not a subagent's own figures.

The cap works the same way. It applies to the whole configuration, main agent and subagents together, so the developer adds up every request behind one quiz before comparing the total with the limit.